**If I close the privacy-legal matter I'm currently working in, it stays selected until I pick another one, right?**

No. In the privacy-legal plugin from Anthropic's claude-for-legal repository, closing the active matter also detaches you from it: the `Active matter:` line in the practice-level CLAUDE.md, the plugin's practice profile, is set to `none — practice-level context only`. That reset applies only if the closed matter was the active one.

The command is `/privacy-legal:matter-workspace close <slug>`, with the slug being the matter's folder name. It confirms that `matters/<slug>/` exists, appends a "Closed" entry with today's date to `matters/<slug>/history.md`, the matter's event log, and moves the folder to `matters/_archived/<slug>/`.